The Anthropic Software Directory Terms limit what a listing means. Inclusion of Software, such as an MCP server, Skill folder, plugin, or app, in one or more Anthropic directories, repositories, surfaces, or similar offerings does not create any partnership, employment, or agency relationship between the submitter and Anthropic. It also does not grant the submitter any rights to use Anthropic's name, trademarks, or intellectual property.